Kofi maintains his firm's accounting automation. An export request went out, the usual list of query errors showed nothing, and yet no file ever appeared. The `tres-report-create` skill in the TRES Finance plugin for Claude Code warns about one cause.

According to the skill, the BFF, the TRES backend that receives the GraphQL queries, strictly validates variable types. A wrong type, such as declaring `outputFormat` as `String` instead of `ReportOutputFormat`, returns HTTP 400 and no report is created. The `execute` tool of the `tres-mcp` MCP server surfaces this failure under an `error` / `error_type` field rather than the GraphQL `errors` array, which makes it easy to miss. Kofi should look at `error` and `error_type` in the tool's response, correct the declared types, and confirm that a report row exists by polling on its exact name.